**After choosing my MCP tunnel for an agent, the Console wants a Subdomain and a Path. What goes in each?**

These two fields identify one private Model Context Protocol (MCP) server behind the tunnel. MCP tunnels on Claude Platform (research preview) give each exposed server a hostname under your tunnel domain, for example `docs.<your-tunnel-domain>`. For **Subdomain**, enter the subdomain that your proxy, the routing component in your network, sends to the specific server you want, which would be `docs` in that example. For **Path**, enter the path that the upstream MCP server itself expects, such as `/mcp` for FastMCP's `streamable-http` transport. The **Resolves to** line in the Claude Console shows the exact URL, so you can confirm it for your Claude Managed Agents agent.